An amateur football league's scheduling app lets Claude draft a season of fixtures through a user-defined tool. The developer has enabled eager input streaming on the Claude API (documented as fine-grained tool streaming), which lets the app see a long tool input while the model is still writing it. Now he wonders whether to text each coach the moment their first match comes through.

He should not. Whatever the app shows or does early should be kept to actions that can be undone. Pencilling fixtures into a draft calendar qualifies, since the draft can be cleared. A text message that a coach has already received cannot be taken back. The input can also arrive as invalid JSON, a case the app must handle before running the tool. The messages therefore wait until the complete input has been checked and the tool has run.